An admin has just told Kwame, a construction project coordinator, that Claude is now hooked up to Asana. Kwame doesn't want to find out by filing a junk task that someone will have to delete, so he looks for a harmless check.

Claude Tag has a simple one for the Asana connector. In a channel where the connector is on, he starts a new thread and asks:

```text
@Claude what can you access from this channel?
```

Asana appears in Claude's list once the connector is live. Two conditions matter for the check: the channel must be one where the connector is on, and the thread should be new, since new threads pick up the connector on their own. When Kwame sees Asana listed, he can ask Claude to file tasks or pull project status in that channel.